Five to ten lines is the size of the code contribution that one Claude Code plugin requests from the user. Rather than handing over a complete solution, its learning mode stops when the work reaches a meaningful decision point and asks the person to write those lines. This is the behavior of Learning Output Style, a plugin in the claude.com marketplace.